**Claude keeps misreading a tiny label in my chart. I've rewritten the prompt five times telling it to look carefully. What wording actually works?**

No wording will fix this one. Claude sees an image once, at a fixed effective resolution. If a chart label or a pair of closely spaced lines is too small at that resolution, no amount of prompting recovers it. A person would lean in for a closer look, and Claude cannot do that on its own. The Claude Cookbook notebook "Giving Claude a zoom tool for reading fine image detail", written in Python and run on `claude-fable-5`, solves the problem with a tool. Claude asks for a region, and your code crops it from the full-resolution original image and returns it magnified.